The error handler in Sam's plugin backup service logs only status numbers. For his Claude Enterprise organization, a biotech lab, the dashboard shows "400" and "403" with nothing more, and he can't group the failures by cause.

The Download Plugin Version Archive endpoint of Anthropic's Plugins API puts a more specific value in the response body, at `error.details.error_code`. Besides the general HTTP errors that any method can return, it can send three codes:

- `cmek_key_disabled`, with HTTP status 400
- `cmek_key_network_blocked`, with HTTP status 400
- `sandbox_egress_restricted`, with HTTP status 403

Since two of these share status 400, and a malformed `organization_id` also returns a 400, the status alone can't separate them. Sam should parse the body of failed responses and log `error.details.error_code` next to the status.